# Real user monitoring data in the Datadog REST API

RUM, short for real user monitoring, has four endpoint entries in the Datadog reference that ships with the `datadog-api` skill in Anthropic's claude-tag-plugins repository. All four are v2.

Individual events are retrieved with `POST /api/v2/rum/events/search`, which covers sessions, views, actions, errors and resources. Its body has the form `{"filter":{"query","from","to"},"sort","page"}`. A search for errors in one application over the last hour could use this filter, with the application's ID in place of `<id>`:

```json
{"filter":{"query":"@type:error @application.id:<id> @error.source:source","from":"now-1h","to":"now"}}
```

Two details of that body connect to rules that run across the API. The first concerns time. A v2 filter object accepts relative values like `now` and `now-1h`, ISO-8601 strings, or Unix milliseconds. By contrast, v1 endpoints generally want Unix seconds, and `/api/v2/query/timeseries` wants milliseconds in its body. The reference identifies mixing these units as the most common bug that silently yields wrong results.

The second concerns wrapping. The RUM search body begins directly with `filter`, as v2 logs and events search do with their flat `{"filter": ..., "page": ...}` shape. The collection endpoints that the reference lists (incidents, users, downtime, notebooks and spans) instead use the JSON:API envelope, `{"data": {"type": "...", "attributes": {...}}}`, which becomes `{"data": [...]}` on lists.

The remaining endpoints handle summaries and configuration. `POST /api/v2/rum/analytics/aggregate` aggregates RUM events and has the same shape as log aggregation. `GET /api/v2/rum/applications` lists RUM applications. Custom RUM-based metrics are reached with `GET` or `POST` on `/api/v2/rum/config/metrics`.